**Q: Can a Claude Code hook ring a bell or pop up a desktop notification if it has no terminal attached?**

A: Yes, from Claude Code 2.1.141 onward. That release added a field named `terminalSequence` to the JSON output that hooks return. With it, a hook can emit desktop notifications, window titles and bells, and it can do so without a controlling terminal. If you want a hook to alert you or change the window title, include `terminalSequence` in the hook's JSON output and make sure you are running 2.1.141 or later.